Passing a context into each request and configuring a client through option functions are familiar habits in Go code. A Go application can keep both habits when it calls the Claude API, provided its toolchain is Go 1.25 or newer. The library built around context-based cancellation and functional options is the Anthropic Go SDK. In a typical call, the context comes first and the request parameters second:

```go
message, err := client.Messages.New(context.TODO(), anthropic.MessageNewParams{
	Model:     anthropic.ModelClaudeOpus5_6,
	MaxTokens: 1024,
	Messages:  messages,
})
```